**Q: So I shut down the dispatcher in the openshell-policy quickstart while an agent was halfway through a turn, and now the session just sits on a tool call. What happened, and how do I get it moving?**

When the dispatcher is stopped mid-turn, `on-work.sh` stops the OpenShell sandbox. That kills the worker without letting it run its own shutdown, so the Claude Managed Agents session can stay parked on its tool call. It stays that way until you run `agentpolicy resume --session`. The quickstart's `ARCHITECTURE.md` in claude-quickstarts treats this as an open point and names an improvement: signalling `ant` inside the sandbox first would let it hand the work item back.